**Is there a Claude plugin for making the kind of video where one person just talks to the camera?**

Yes. That format is usually called a talking-head video, and the Claude marketplace lists a plugin for it named AI Producer by OpusClip. According to its listing, the plugin is for creating an editable talking-head video in chat, so the work begins in a conversation and the resulting video can still be changed. The listing for AI Producer by OpusClip is at claude.com/marketplace/plugins/ai-producer-by-opusclip.